The Files API and the code execution tool of the Anthropic API fit data analysis naturally, but the pair has other uses as well. With files uploaded by ID and Python running in an isolated Docker container, Claude can take on image processing and manipulation, document parsing and transformation, mathematical computations and modeling, and report generation with custom formatting.